A project-tracking company wants one place in its app where users can filter their alerts and clear many at once. Its new product manager, Nadia, has a designer, an engineer and reviewers spread across time zones, and she wonders how the idea gets from her head into code.

Claude Design and Claude Code cover the path in four steps. Nadia describes the feature in a conversation: a notification center with filtering and bulk actions. Claude builds a first prototype from the organization's design system, which keeps its colors, type and components in one place in Claude, and the designer refines it on the artboards. Nadia shares the design for an async review, where teammates play the prototype and comment on their own time. Finally, the engineer opens the design in Claude Code and asks Claude to implement it.